In the repository of Anthropic's commerce blueprint, the merchant agent's capabilities ship as skills. The skills cover sales analytics, catalog and inventory management, marketing and promotions, and in-portal UI such as charts and dashboards. The merchant agent is the blueprint's agent for the people running the store, alongside a shopping agent for customers.